The Video SDK Unity 5-Minute Preflight Runbook is a file at `skills/video-sdk/unity/RUNBOOK.md` inside the partner-built Zoom plugin, which lives in Anthropic's knowledge-work-plugins GitHub repository. Its opening instruction is "Use this before deep debugging," and it applies to Zoom Video SDK integrations built in Unity. The runbook calls itself an operational convention that is recommended rather than a required skill file. The skill's actual entrypoint is `SKILL.md`.